`/sandbox` is the Claude Code command that toggles sandbox mode, turning it on or off from inside a session. Like every Claude Code command, it is recognized only when it comes at the start of your message. Availability is limited: the command works on supported platforms only, so not every installation offers it.

```text
/sandbox
```